Authenticating Claude Code with a third-party provider, an API key, or a bearer token like `ANTHROPIC_AUTH_TOKEN` rules out one error entirely. It needs an Anthropic credential profile as the active credential source, and there are three ways to end up with one: naming it in `ANTHROPIC_PROFILE`, having Claude Code find it as the active profile in your Anthropic configuration directory, or signing in without an API key, which makes Claude Code write one. Only those sessions can hit the Anthropic profile login expired error.